`timeout_seconds` in a `wait` call's input can shorten the hold, the time for which an application leaves that call unanswered. With async tools on the Claude Messages API, the loop holds only if Claude's response calls nothing but `wait`. The hold lasts at most the minimum of the application's maximum wait and any integer `timeout_seconds`. If other tools are called too, the limit is 0, and the loop just collects calls that have already finished. In Python:

```python
MAX_WAIT_SECONDS = 600
calls = [block for block in response.content if block.type == "tool_use"]
limit = 0
if all(call.name == "wait" for call in calls):
    timeouts = [call.input.get("timeout_seconds") for call in calls]
    limit = min([MAX_WAIT_SECONDS, *(t for t in timeouts if isinstance(t, int))])
```